**WSL as the Windows home for `ant`**

WSL, short for Windows Subsystem for Linux, lets Windows developers install `ant`, Anthropic's CLI for the Claude API. Run the curl install command inside WSL:

```bash
curl -fsSL https://platform.claude.com/install/ant.sh | sh
```

One rule follows from signing in there. If you run `ant auth login` inside WSL, your code has to run inside WSL as well, so that it finds the sign-in.